**The `http://` prefix and the one exempt provider**

An `issuer_url` beginning with `http://` blocks startup when you upgrade self-hosted Claude Managed Agents from 0.17.0 or earlier. The new release stays down until that identity provider uses HTTPS, so the move has to happen first. One exception exists: the mock sign-in provider from the quickstart is exempt from the requirement. During the move, keep the provider, the issuer entry's `name`, and the callers' subjects unchanged.